`managed-agents/knowledge-wiki/example_data/analyst_note_synthetic.md` is a file in the anthropics/claude-quickstarts GitHub repository. It serves as example data for the knowledge wiki quickstart, which uses M&A (mergers and acquisitions) due diligence as its worked example. The heading of the file reads "[SYNTHETIC DOCUMENT — created for this demo, not a real research note]". Its content is written as a flash note from a made-up firm, "Example Capital Research", about Permira's offer for Squarespace.